"Adaptive (always on)" is the thinking mode of Claude Fable 5. Under adaptive thinking, the model makes the decision about how much to think, and the developer steers that decision through the effort parameter. It differs from extended thinking, the manual mode built around `budget_tokens`, which is a feature of earlier Claude models.